# Worked example: a repository that installs from a private registry

A team turns on PR Steward, which pushes commits to GitHub pull requests and attempts to fix failing checks, for a repository whose dependencies come from a private package registry.

**Starting point.** Nobody has chosen an environment for PR Steward at the organization or repository level. In that state PR Steward can use the organization's default environment. This organization has none, so PR Steward runs in an Anthropic-hosted environment, which has neither a setup script nor environment variables.

**Adding the login.** An admin sets up Claude Tag and creates a Claude Tag bundle, which is where a credential for PR Steward is kept. PR Steward works unattended and reads pull request text from other people, which could steer its use of the login. The admin therefore limits the credential to the registry host and to the permissions that building and testing require, and turns on the bundle's **Everywhere** switch.

**The failure.** On the next pull request, the install fails with a 403 that starts:

```text
denied by policy: this host's bundle of logins and rules isn't turned on for PR Steward
```

**Everywhere** didn't help, because it is separate from the **PR Steward** switch.

**The repair.** The build does need this host, so the admin opens **Organization settings > Claude Tag**, selects **Bundles**, and opens the bundle. Under **Where it applies**, they turn on the **PR Steward** row's switch and click **Save changes**. All credentials in that bundle are now available on any pull request that PR Steward handles in the organization.